A Claude API request succeeds, includes a valid `cache_control` breakpoint, and yet reports `cache_creation_input_tokens: 0`. One explanation is that the marked prefix was too short. Prompt caching skips short prefixes silently, without returning an error, so the zero is the clue. The threshold involved is the minimum cacheable prefix length. It differs between Claude models, so compare the prefix's token count against the figure for the specific model being called.